**Exercise: true or false on Claude Tag proxy rule events**

Each statement concerns the Activity Feed, which records Claude Tag changes while the Compliance API is on. The Claude Tag API is in beta and is limited to Claude Enterprise organizations. A proxy rule is a domain entry in a Claude Tag Bundle, or the hosts and paths that get a Bundle credential.

**1. A single `ccr_agent_proxy_rule_updated` event is enough to tell what was edited in a domain entry.**
False. The change is worked out by comparing that event with the previous one that carries the same `rule_id`.

**2. A block entry appears in the event with `action` set to `block`.**
False. The value is `deny`. An allow entry has `allow`, and an entry that requires approval has `require_approval`.

**3. Code that parses a domain entry's rule events needs different field names for a credential's rule events.**
False. The fields are the same, including `hosts`, `ports`, `methods`, `hosts_truncated`, `ports_truncated`, `path_pattern_count` and `action`.

**4. If two consecutive events for one `rule_id` match, the rule's paths are unchanged.**
False. An edit to the text of a path pattern or path prefix doesn't show up in the comparison. Under a customer-managed encryption key, or when the organization couldn't be checked for one, fields such as `hosts` and `methods` are also empty whatever changed.

**5. The present wording of a path pattern or prefix is found outside the feed.**
True. Reading the domain entry or reading the credential gives the current text.

**6. That read reveals the paths of every credential.**
False. The paths of a read-only credential are visible only in claude.ai.